A senior developer preparing for his annual review has written fewer lines of code than last year, yet he kept several features moving at once by directing AI agents. He wants a way to explain his worth. Anthropic's 2026 Agentic Coding Trends Report forecasts that in 2026 the value of an engineer's contributions shifts to four areas: system architecture design, agent coordination, quality evaluation and strategic problem decomposition.

The report uses the word orchestration for directing AI agents that write code. Engineers who master it, Anthropic says, can shepherd multiple features through development simultaneously, applying their judgment across a broader scope than individual implementation previously allowed. The claim is conditional on mastering orchestration. He could organize his self-review under the four areas and cite the report as a forecast of where value is heading.